**Who actually does the testing when I run a TheySaid usability test from Claude, and what comes back?**

AI testers do it. According to TheySaid's listing in the Claude marketplace, these AI testers navigate the product under test, surface friction points, and deliver findings written in plain language. A friction point is a place where using the product is harder or more confusing than it should be. TheySaid describes the output as "plain-language findings you can act on immediately". That is TheySaid's own description of its plugin.